Keeping PgBouncer in front of the database is possible while preparing self-hosted Claude Managed Agents for 0.20.0, provided that it moves from transaction mode to session mode. A mode change made without restarting PgBouncer causes some API requests to fail, and agent sessions can stay unresponsive for several minutes if you don't restart your servers, so reconnecting them is part of the job. Remember any override set for your database or user, because it needs the new value too. The setting, in `pgbouncer.ini` or the provider's settings, is `pool_mode`, and its value becomes `session`.